Once a transcript is stored under `transcripts/` in a customer-held Amazon S3 bucket for Claude Platform's Enterprise Frontier Safeguards (EFS), neither the IAM role that wrote it nor the role used for review can open it. The reasons differ by role. For the transcripts role, `anthropic-efs-${RoleDigest}-transcripts`, no statement grants `s3:GetObject` at all. For the review role, `anthropic-efs-${RoleDigest}-review`, the `s3:GetObject` grant reaches only `review-cases/*` and `review-responses/*`, which leaves `transcripts/` outside it. The CloudFormation template fills in `${RoleDigest}` in both names.